A product manager at an events company asks her developer whether their invisible meeting observer can capture slides and typed comments as well as voices, and how it requests them.

It can request all of them in one message. In the Zoom plugin's RTMS (Real-Time Media Streams) bot example, `subscribeToStreams` subscribes to all five available streams: audio, video, transcription, share (screen share) and chat. It does so by sending a JSON message over the media WebSocket, the connection that carries meeting content, right after that socket connects:

```javascript
mediaWs.send(JSON.stringify({
    type: 'subscribe',
    streams: ['audio', 'video', 'transcription', 'share', 'chat']
}));
```

Slides shown by screen sharing fall under `share`, and typed comments fall under `chat`. The developer adds one caveat: RTMS bots are read-only services, suited to observing and transcribing rather than interacting.